Zoom WebSocket subscriptions are account-level, so the Zoom plugin's example has to discard events for meetings it isn't following, a step it labels critical. Its handler takes `String(payload?.object?.id)` as the meeting ID and exits early when that ID is not being tracked. Tracking starts in `trackMeeting`, which fetches the meeting's details and stores `String(meeting.id)`. Tracking stops on `meeting.ended`:

```javascript
case 'meeting.ended':
  console.log(`🏁 Meeting ended: ${payload.object.topic}`);
  trackedMeetings.delete(meetingId);
  break;
```

The IDs live in a Set named `trackedMeetings`, shown in the guide "Retrieve Meeting Details and Subscribe to Events".